A marketing analyst who is good with Claude keeps getting interrupted. Since her company launched Claude Enterprise ten days ago, colleagues stop by at all hours with half-finished campaign briefs and ask her to look at their prompts. The rollout coordinator wants to keep that help available while giving it a fixed place in the calendar.

Office hours are the format that the Claude Enterprise administrator guide recommends here. They are drop-in sessions, held weekly or biweekly, where users bring real work and get hands-on help from champions, the enthusiastic early adopters who drive adoption in their teams. The coordinator books a recurring slot, staffs it with the analyst and other champions, and tells colleagues to bring the task they are stuck on. Office hours are especially valuable in the first 30–60 days, so he starts right away.